Once issued, a Safety Notice (a message from Anthropic about cases or the organization) stays the same, so polling for notices follows creation time, unlike polling for Safety Cases. There is no `updated_at` to filter on and no `order_by` parameter. Keep the highest `created_at` seen so far, send it as `created_at[gte]` together with `order=asc`, and use `id` to recognize notices that come back twice. In the Safety Cases API (beta, Anthropic's Compliance API), the endpoint to poll is:

```http
GET /v1/compliance/review/notices
```